**Q: We have `Bash(rm *)` as a deny in managed settings. I assume the HIPAA mod in Claude Code applies patterns like that to plugin calls too, not only to MCP tools?**

A: It does. In the `hipaa-default` mod, `ceiling`, the value that leads to a refusal, is also `deny` on a mod's or hook's call of any tool that a deny rule in managed settings covers. The rule's content is included, so `Bash(rm *)` and `Read(path)` both apply, matched as they are for the model. Two things are not held: a shell form that Claude Code only asks the model's user about, and any other rule that a tool applies only while it runs.